A manufacturing firm's help desk app shows a ticket for each new hire. Each ticket should say whether that person has joined the company's Claude organization yet. At present the app downloads all invitations and searches them every time a ticket opens.

A direct lookup fits better, provided that the ticket stores the invite's ID, which starts with `invite_`. In the Claude Enterprise Admin API, `GET /v1/organizations/invites/{invite_id}` returns one invite by ID. It requires an Enterprise Admin API key with the `read:members` scope, so the lookup needs no write permission. In the Python SDK:

```python
client = anthropic.Anthropic()

invite = client.organization.invites.retrieve("invite_01QrStUvWxYzAbCdEfGhIj")

print(f"email: {invite.email}")
print(f"status: {invite.status}")
```

The ticket can then display `status`, which shows whether the invite is `pending`, `accepted` or `expired`.